# Worked Example: Why a Verified Domain Is Not Enough in Claude Enterprise

Dana administers a new Claude Enterprise organization and wants to start creating groups. Her domain shows as verified, and her identity provider (IdP) is connected, so she asks whether she is ready.

She compares her position with the three prerequisites that block group setup outright:

| Blocker | Dana's status |
|---|---|
| IdP connection configured and single sign-on enforced | Connected, but not enforced |
| Provisioning app set up in the IdP | Not started |
| Domain verified and claiming on | Verified only |

The connection matters because Claude reads groups from the IdP, and no connection means no sync. Dana has that piece, but single sign-on still has to be enforced. The provisioning app is the IdP's half of the sync, so her groups will not push to Claude until it exists.

The domain row surprises her. Verifying proved that her company owns the domain. Claiming is a separate step that routes everyone signing in with an address on that domain into the organization, so every future sign-up lands inside its controls.

Until she claims, the gap is real. Several colleagues opened non-Enterprise Claude accounts with work emails before the organization existed. Those accounts, and everything done in them, sit outside the organization. New colleagues can still sign up outside it, beyond the reach of her controls.

Dana schedules claiming last. It requires a verified domain, restricted organization creation on that domain, enforced single sign-on, and live provisioning. It cannot be reversed, and it starts a 30-day migration window for members with personal accounts on the domain, so she warns them first.